A developer behind a board game design assistant runs many test sessions in which one agent directs several others. She assumes the transcripts vanish when the work finishes, and she is about to write that in her project's README.

They don't vanish. In Claude Managed Agents (beta), a session is a stateful resource, and its transcript persists until she deletes it. Her test routine needs a deletion step if she wants old sessions gone.

Multiagent orchestration, the feature that lets one agent coordinate others, is not eligible for zero data retention (ZDR). The one exception is self-hosted Managed Agents under Legacy ZDR. It is also not eligible for HIPAA, and that status applies to all Managed Agents sub-features. These terms cover three endpoints: `/v1/agents`, `/v1/sessions` and `/v1/environments`. Her README can accurately say that transcripts remain until someone deletes them.